"I think the disconnect silently failed," a junior developer on a food-truck ordering agent writes in the team chat. He retired a vendor's point-of-sale login, pulled up the record afterwards, and the server address was still sitting there.

The call worked as designed. In Claude Managed Agents (beta), that login is a credential inside a vault, the collection of credentials tied to one end user. He had called:

```
POST /v1/vaults/{id}/credentials/{cred_id}/archive
```

Archiving purges the secret payload, so the token is gone. The credential's key remains visible: `mcp_server_url` for an MCP credential, or `secret_name` for an environment variable credential. The record therefore still shows which service it belonged to, and the key is free for a replacement credential. Archived credentials appear in list results only with `include_archived=true`. Removing the record altogether takes a delete, which is a hard delete.